**Q: Same workspace, same payload: Claude Sonnet 5.6 answers and Claude Opus 5.6 complains about data retention. Aren't the 5.6 models governed by the same rules?**

They differ on this point. Claude Sonnet 5.6 has no data-retention requirement, and neither does Claude Opus 5.5. Claude Opus 5.6 does: when the organization or workspace uses zero data retention (ZDR) or keeps data for less than 30 days, it returns `400 invalid_request_error` with "In order to access this model, your organization or workspace must have data retention enabled."

That error is lifted if Anthropic has authorized your organization to use Claude Opus 5.6 with ZDR. Otherwise the retention setting has to reach 30 days. When you call Claude Opus 5.6 through a cloud platform, 30-day retention may need turning on there.